**Q: New to this. When Claude Desktop talks about an "SSH session" in the Code tab, does that mean Claude Code is still running on my laptop?**

No. In the Code tab of Claude Desktop, an SSH session runs Claude Code on a remote machine that you manage. You begin the session from the Claude Desktop app, add an SSH connection, and choose a folder on the other machine, but Claude Code itself runs over there. It signs in and runs commands on that remote machine as you, which is why Anthropic says SSH sessions are meant for machines you trust.